A volunteer maintainer of an open-source library lets an AI assistant update the project's task list. Two things are on his mind: he wants a record of what has been changed, and he is about to replace his laptop and needs to bring the whole tracker with him.

Saga — Project Tracker for AI Agents, available in the Claude marketplace, covers both. It keeps an activity log in which, as its listing states, "Every mutation is automatically tracked". A mutation is a change to the tracked data, and because the logging is automatic, nobody has to remember to record it. For the move, Saga offers import and export of a full project as JSON, meant for backup and migration. The maintainer can export the project as JSON before retiring the old laptop, keep that export as a backup, and import it on the new machine.